# Timeline of a Zoom Video SDK Session on Android

The preflight runbook for Video SDK Android, part of the partner-built Zoom plugin in Anthropic's `anthropics/knowledge-work-plugins` repository, sets out what should be true at each stage of a session. Arranged in time, its advice reads as follows.

**Before anyone joins.** The Video SDK app credentials, the SDK Key and Secret, are stored server-side. The backend generates the session JWT token that the app will use. Three session fields have to be resolved ahead of the join: `sessionName`, `userName` and the role type.

**Start-up through the live session.** The runbook gives four lifecycle steps in a fixed order:

1. Initialize the SDK client/context and register event listeners.
2. Generate or fetch the session token from the backend.
3. Join the session and establish media streams.
4. Handle participant, media and control events while the session is active.

Listener registration belongs to the first step, so it happens before the token is fetched and before the join.

**While events arrive.** Participant state should be keyed by user/session IDs. Video, audio and share streams pass through subscribe and unsubscribe transitions, and the app should reconcile them. Reconnect events and device-change events are to be treated as first-class state transitions.

**At the end.** The app leaves or ends the session and releases its helper and client resources. It also removes its listeners, which avoids duplicate callbacks on rejoin.

**Ahead of the next deployment.** The runbook pairs cleanup with what it calls upgrade posture: SDK version compatibility should be re-checked before deployment updates.